A Claude API call can consume more tokens than its ordinary input and output alone would suggest, while its pricing method stays the same as that of any regular request. The added tokens come from a special system prompt, the `tools` parameter, and the content blocks for tool use and for tool results, and all of them count toward the total cost. That is how tool use pricing worked as described by the evaluation answers in the Claude Cookbook's retrieval augmented generation guide, dated July 2, 2024.